Prompt ideas keep getting lost at a board game publisher, so a developer wants each designer's Claude conversation copied into an internal wiki while the conversation happens. Nothing needs to be blocked.

Inference hooks, available only to Claude Enterprise organizations, can supply that feed. Anthropic sends a signed HTTPS `POST` for each governed request to an endpoint the company hosts, called the AI security server. The request body, or frame, carries the conversation transcript, and the server answers with an allow or deny verdict. An archiving server skips the rules entirely and gives every frame the same reply with status 200:

```json
{"action": "allow"}
```

Once that reply has gone out, the server stores the frame it received. The developer still verifies request signatures, since a server without that check accepts unsigned requests from anyone who can reach it.